With the URL of a remote MCP server in hand, a developer building an agent visually needs a place to enter it and a way to authenticate the agent to act on their behalf. One field handles both steps. In the Claude Console's beta agent builder for Claude Managed Agents, that field is named MCP servers, and it sits alongside the model and system prompt, Tools and Skills fields.